The `model_group` entry labeled "Claude Opus 4.x" in Anthropic's example Rate Limits API response bundles five model strings under a single set of organization-level limits. A model group is a set of model versions that share limits. This one has three limiters: `requests_per_minute`, `input_tokens_per_minute` and `output_tokens_per_minute`. The numbers below are sample values from that example:

```json
{
  "models": [
    "claude-opus-4-5",
    "claude-opus-4-5-20251101",
    "claude-opus-4-6",
    "claude-opus-4-7",
    "claude-opus-4-8"
  ],
  "limits": [
    { "type": "requests_per_minute", "value": 4000 },
    { "type": "input_tokens_per_minute", "value": 10000000 },
    { "type": "output_tokens_per_minute", "value": 800000 }
  ]
}
```